**Worked example: choosing an SDK version for an Admin API automation script**

An operations engineer is writing one Python script, on the Anthropic Python SDK, for organization administration. It has five jobs, and each traces to a release.

*Job 1: adjust workspace rate limits.* The Admin API gained workspace rate-limit updates in version 1.16.0 (2026-10-20).

*Job 2: end members' sign-ins.* Version 2.6.0 (2026-11-05) added support for signing organization members out everywhere. The same release brought error codes for External Key validation failures and an error code for ramp limit errors.

*Job 3: handle Claude Code managed settings.* These joined the Admin API in version 2.11.0 (2026-11-19).

*Job 4: work with External Storage.* Version 2.13.0 (2026-11-23) added it to the Admin API beta, so this job relies on beta functionality.

*Job 5: receive alerts instead of polling.* Organization webhook endpoints, together with user profile enforcement events, came in version 1.17.0 (2026-10-20). Events for external key failure and recovery were added in 2.10.0 (2026-11-17), and events for external storage failure and recovery in 2.13.0. The `user_profile.program_status_updated` event dates from 2.7.0 (2026-11-09).

Error handling adds one more input. The script writes through the Admin API, and version 2.7.0 added the `sandbox_egress_restricted` error to Admin API write methods; version 2.11.0 added it to the plugin methods as well.

The highest version on the list is 2.13.0, so the engineer sets that as the minimum. Dropping External Storage and its events would lower it to 2.11.0.